Abo Fles Pane is a plugin listed in the Claude marketplace. It adds a pane, a panel that sits beside the chat, for Abo Fles. The listing describes it as a companion of the Abo Fles plugin and states that it needs that plugin, so Abo Fles Pane does not work alone. Abo Fles and Abo Fles Pane are two separate plugins, and the dependency runs from the pane to Abo Fles.